`AnthropicApiException`, `AnthropicIOException` and `AnthropicInvalidDataException` each point to a different stage of a Claude API call in the Anthropic C# SDK:

- `AnthropicApiException`: the API replied, and the reply was an error response.
- `AnthropicIOException`: the SDK could not connect to the API.
- `AnthropicInvalidDataException`: code directly accessed a response property whose data doesn't match the expected type.

All three extend `AnthropicException`, as do the SDK's other exceptions.